**Remote and Remote MCP in the Claude Marketplace**

Remote is a company in the business of global employment. According to its listing in the Claude marketplace on claude.com, the work Remote operates spans six areas: contracts, payroll, compliance, legal entities, org structure, and time off. Together these make up what the listing calls a customer's Remote employment infrastructure.

The Remote connector is the link between that infrastructure and an AI tool. Its marketplace entry carries an "Add to Claude" option and a one-line summary: "Connect any AI to your Remote employment infrastructure". Although the entry appears in Claude's marketplace, its wording is not limited to Claude, since the summary speaks of any AI.

Remote MCP is the name that the listing gives to the connection itself. In the listing's description, Remote MCP gives any AI tool "a live, secure connection" to the infrastructure that Remote runs. Both adjectives, live and secure, are the listing's own characterization of the product.

Five uses are named for the connector. The first is querying workforce data in natural language, meaning in ordinary sentences. The other four are building compliance dashboards, planning reorgs (reorganizations), auditing contracts, and automating HR workflows. Several of these uses line up with the areas that Remote says it operates: contract audits with contracts, compliance dashboards with compliance, and reorg planning with org structure.